**Moving detail out of `SKILL.md`**

When a skill in a Claude plugin needs more material than fits well in `SKILL.md`, such as a list of expense categories, the extra content can go in separate files within the skill's folder. Claude learns when to load such a file from a mention in `SKILL.md`, so an instruction like "Pick the category from `references/categories.md`" should point to it. Code is kept in `scripts/`, while templates, images, and data files go in `assets/`. Documentation for Claude to read on demand, like the category list, belongs in `references/`.